**Q: Adding a member in Claude and the seat type I want isn't in the selector. Why?**

The selector lists only the seat types that your plan already owns. On Claude Team and Enterprise plans, a seat type your organization doesn't hold won't be offered when you add a member in Organization settings > Members.

A different case looks similar: the seat type does appear, but every seat of that type is already assigned to someone. If you select it then, Claude prompts you to purchase a seat. A missing option means the plan owns no seats of that type, while a purchase prompt means the ones it owns are all taken.